The right level of abstraction for a Claude agent's tools has two sides, according to Claude Academy's course on Claude with Google Cloud's Vertex AI. Each tool should be general enough to be useful in multiple contexts, and specific enough to accomplish meaningful work when combined with other tools. The course's social media video agent shows such a set: `bash`, `generate_image`, `text_to_speech` and `post_media` together support both fully automatic and collaborative interactions.